Touring bands email their stage requirements to a concert venue as PDF attachments. The venue's Rust booking system should ask Claude to list the equipment each act needs, and the developer has begun writing a function that turns the attachment into an encoded string.

Anthropic's Rust SDK (in beta) has a constructor for this case: `DocumentBlockParam::from_pdf_bytes(bytes)`. It accepts the file's bytes as they are, and the SDK handles the base64 encoding, so the hand-written function can go.

```rust
let user = MessageParam::user([
    DocumentBlockParam::from_pdf_bytes(bytes).into(),
    ContentBlockParam::text("List the equipment this band needs."),
]);
let params = MessageCreateParams::new("claude-opus-5-6", [user], 16000);
let message = client.messages().create(&params).await?;
println!("{}", message.text());
```

The PDF block occupies the same position in the array that an image block would, followed by the text of the question for `claude-opus-5-6`.